**I keep seeing "vendor-check" mentioned alongside Anthropic's plugins. What is it?**

The vendor-check skill belongs to the Legal Productivity Plugin, which Anthropic publishes in its GitHub repository anthropics/knowledge-work-plugins. Its job is to check the status of existing agreements with a vendor across the systems that are connected: a CLM (contract lifecycle management system), a CRM, email, document storage and chat. From those searches it builds a consolidated view of the legal relationship with that vendor. The view includes a gap analysis, which shows what agreements exist and what might be missing, and it includes upcoming deadlines. The plugin is primarily designed for Cowork, Anthropic's agentic desktop application, and it also works in Claude Code.